**Choosing the update channel with or without the admin console**

When Claude Desktop devices are configured with neither a bootstrap server nor the admin console, the update channel belongs alongside their existing configuration; an MDM (mobile device management) profile that sets the inference provider is one example. Organizations that use the admin console choose it on the **Telemetry & updates** page under **Organization settings**, unless the device has an MDM profile limited to app-behavior keys, which then holds the value. The console control is labeled **Release channel**, and the configuration key is `releaseChannel`.